A 6.5% pre-tax rate at a 25% tax rate works out to 4.875% after tax, since `6.5% × (1 - 25% tax rate) = 4.875%`. Anthropic's initiating-coverage skill, in the equity-research plugin of anthropics/financial-services, uses that illustration to show the tax adjustment. The pre-tax figure comes from the current borrowing rate or the implied yield on bonds; for a private company it is instead the risk-free rate plus a rating-based credit spread. This is how Task 3 (Valuation Analysis) determines the cost of debt.